**Shaving latency by executing Claude's tool calls mid-stream: any catch?**

Our assistant has a tool that updates orders. To feel faster, we fire it the moment the call has streamed in, without waiting for the rest of the response.

**Answer:** The catch is streaming refusals. A safety classifier can stop a Claude response after a tool call has already streamed, so your order could be updated by a turn that ends up refused. Hold any tool that changes something until the stop reason arrives, which happens only at the end of the stream. In the Messages API, it comes on the `message_delta` event. If `stop_reason` is `"refusal"`, discard the partial output and remove the declined turn from the history.